Leave the old release up and confine setting changes to the incoming release's files: unless a particular procedure states otherwise, that is how special-case preparation is done for a self-hosted Claude Managed Agents upgrade. Network setups are one such case. Two conditions together decide whether it concerns you. You are moving off version 0.16.0 or something older, and some inbound or outbound traffic of your server goes through an intermediary. The intermediaries that count are proxies, firewalls, and model gateways.